Option+Shift+C on Mac, or Alt+Shift+C on Windows, hides or shows comments in Claude Docs. The shortcut has a focus condition: focus must be on one of the doc's own controls. Pressing Escape, which leaves the text, is one example of how focus gets to such a control before the combination is pressed.